`TextBlock.Citations` holds the citations attached to one text block of a Claude response in the Anthropic C# SDK. The property is null when the block cites nothing. Code that iterates over it should therefore substitute an empty collection, which the `??` operator does in one line. In the sample, `response` comes from `client.Messages.Create`, and `text` is each `TextBlock` in it.

```csharp
foreach (var block in response.Content)
{
    if (!block.TryPickText(out var text)) continue;

    foreach (var citation in text.Citations ?? [])
    {
        if (citation.Value is CitationCharLocation c) Console.WriteLine(c.CitedText);
    }
}
```